Priya, a commercial counsel at a furniture distributor, ran a supplier agreement through the `/review-contract` skill in Anthropic's Legal Productivity Plugin. She got clause analysis and redlines but nothing about who in the company should approve the deal, while a colleague at another firm had received exactly that.

The difference comes down to Step 8 of the skill's workflow, called CLM Routing. CLM stands for Contract Lifecycle Management system, and the step applies only when such a system is connected via MCP. The instruction to Claude for the other case is short: "If no CLM is connected, skip this step." Priya's team has no CLM connected, so the missing routing advice is expected behavior. The skill lives in the anthropics/knowledge-work-plugins repository on GitHub, at `legal/skills/review-contract/SKILL.md`.